An opener that suits a CTO differs from one that suits a CFO, so the S&P Global plugin's tear-sheet skill has Claude mark which role each suggested question is meant for. The roles it gives as examples also include CDO, Head of Data, VP Engineering and Head of Procurement. One condition narrows the output: when the user has said who the meeting is with, questions are written for that person's role alone. This is the persona tagging rule for Conversation Starters in the skill's Sales / Business Development template.